A wedding seating planner written in Python gets a good first layout from Claude. The couple then wants changes, and the developer needs the second request to build on the first, including the stronger model's guidance.

The advisor tool (beta, Claude Messages API) lets `claude-sonnet-5`, the executor, consult `claude-opus-5-6`, the advisor. With the Python SDK, the follow-up appends the whole `response.content` and the new user message, then repeats the call with identical arguments:

```python
client = anthropic.Anthropic()
tools = [{"type": "advisor_20260301", "name": "advisor", "model": "claude-opus-5-6"}]
messages = [{"role": "user", "content": "Seat 80 guests at 10 tables."}]

response = client.beta.messages.create(
    model="claude-sonnet-5",
    max_tokens=16000,
    betas=["advisor-tool-2026-03-01"],
    tools=tools,
    messages=messages,
)

messages.append({"role": "assistant", "content": response.content})
messages.append({"role": "user", "content": "Move both families near the stage."})

response = client.beta.messages.create(
    model="claude-sonnet-5",
    max_tokens=16000,
    betas=["advisor-tool-2026-03-01"],
    tools=tools,
    messages=messages,
)
```

Appending the full content is what carries any `advisor_tool_result` blocks forward unchanged.